API keys and Microsoft Entra ID tokens are the two authentication methods that Claude in Microsoft Foundry supports. An API key is copied from the Foundry portal and sent in the `api-key` or `x-api-key` header. An Entra ID token is obtained from Entra ID and sent as `Authorization: Bearer {TOKEN}`. For Claude Mythos models, use Entra ID tokens.